**Q: I'm defining a prompt on my MCP server and it takes an input. What does the object for each input look like?**

Under the Model Context Protocol (MCP) 2026-07-28 schema, each input is a `PromptArgument`, the type that describes an argument a prompt can accept. It has four fields, and only `name` is mandatory:

```ts
interface PromptArgument {
  name: string;
  title?: string;
  description?: string;
  required?: boolean;
}
```

These objects go in the prompt's `arguments` list, which the server returns through `prompts/list`. A code review prompt might declare its input like this:

```json
{ "name": "code", "description": "The code to review", "required": true }
```

You can leave out `title`, `description` and `required`, so `{ "name": "code" }` is still a valid `PromptArgument`.